**`runs` and `model` in a `claude plugin eval` case**

`runs` sets how many times a Claude Code plugin eval case runs per arm, an arm being one side of the comparison between the plugin and a no-plugin baseline. Its default is `3`, and it accepts 1 to 50. `model` chooses the model for the agent under test and defaults to the child session's default. Command-line flags take priority over both: `--runs` overrides `runs`, and `--model` overrides `model`. The command needs Claude Code v2.1.269 or later.

```yaml
---
runs: 5
---
```